Tom's email sequence for his recruiting agency already works, and he does not want it rewritten. He only wants the first sentence to feel specific to each reader, and he worries about what appears when he has nothing on file about someone.

The skill that fits is `ai-snippet-builder`, part of the Enginy plugin in the Claude marketplace. As Enginy's listing describes it, the skill personalizes one line across a sequence. It creates reusable AI snippets, and a snippet can serve as an opening line, a proof point or a buying signal.

Tom's worry is covered by the fallback: the skill creates snippets with a fallback for when a detail is missing. He would build an opening-line snippet and reuse it across the sequence. For whole emails, the plugin has a different skill, `ai-message-builder`, which generates full emails at send time.